`acceptIndividualRecording()` and `declineIndividualRecording()` are the recording client methods with which a participant answers a request for individual recording consent in the Zoom Video SDK for Web. The recording client is the object returned by `client.getRecordingClient()`. The Zoom plugin's recording guide awaits both calls and passes no arguments:

```javascript
// Accept individual recording
await recordingClient.acceptIndividualRecording();

// Decline individual recording
await recordingClient.declineIndividualRecording();
```